A platform engineer named Tomás is reviewing the Android folder of a meeting plugin that his team wants to adopt. He sees several Markdown files and asks which one is the real starting point and which are optional helpers.

In the partner-built Zoom plugin for Claude, kept in the repository anthropics/knowledge-work-plugins, the Meeting SDK Android runbook answers this about itself. It states that the skill's entrypoint is `SKILL.md`. It then describes itself, the file `RUNBOOK.md`, as "an operational convention (recommended), not a required skill file."

Tomás should therefore treat `SKILL.md` as where the skill begins. `RUNBOOK.md`, in `skills/meeting-sdk/android`, is a recommended five-minute preflight checklist to run before deep debugging of a Zoom Meeting SDK integration on Android, and the skill does not require it.